Ravi builds a help widget for an online bike shop, where customers type a question and watch the screen until a reply appears. He scored several Claude models on his test questions and worked out what each correct answer cost, and he assumes the table tells him everything.

It leaves out how long customers wait. An eval that scores accuracy and cost per completed task, meaning the run's total cost divided by the tasks a model got right, doesn't measure latency. Claude's models differ in speed as well as in capability and cost, so this is a separate thing to measure.

Because his users do wait for the answers, Ravi should time each Claude model's responses on his own cases, the same ones he used for scoring. He then has response times to read alongside accuracy and cost.